A candidate-free baseline run opens every measured latency search, the staged comparison of many latency changes to a Claude API workload on an eval. It contains only the current setup, run twice side by side over the same tasks. It happens before the decision rules receive their numbers. Whatever gap appears between the two identical runs is the noise, and it is recorded on two scales: seconds and quality.